Twelve models and seven platform entries support classifying Claude's declined requests. On the platform side, the status is stable for Microsoft Foundry, both variants of Claude Models on Google Cloud (Google managed and Anthropic managed), Claude Platform on AWS, Amazon Bedrock, Amazon Bedrock (bedrock-runtime) and the Claude API. The models are Claude Haiku 5.5, Claude Sonnet 5.5 and 5.6, Claude Opus 5, 5.5 and 5.6, Claude Mythos 5, 5.1 and 5.2, and Claude Fable 5, 5.1 and 5.2. The feature is refusal categories.